# Briefing: the viewer's side of screen sharing in the Zoom Video SDK for Web

This briefing summarizes what the partner-built Zoom plugin's screen-share guide offers an application that displays other people's shared screens. A share view is the rendered picture of another user's share, and `stream` is the media stream from `client.getMediaStream()`.

**One view.** The guide's React `ScreenShare` component registers `active-share-change` and `passively-stop-share` listeners in `useEffect` and removes them with `client.off` on cleanup. A state of `'Active'` leads it to call `stream.attachShareView(userId)` and append the element to a ref container. Otherwise it calls `stream.detachShareView` and empties the container.

**Several views.** Starting with SDK 2.2.10, more than one share can be rendered. One method reports the maximum number of renderable views, another lists the users who are sharing, and each sharer's view is attached in turn.

```javascript
const maxViews = stream.getMaxRenderableShareViews();
const sharers = stream.getShareUserList();

for (const sharer of sharers) {
  const element = await stream.attachShareView(sharer.userId);
  document.getElementById('multi-share-container').appendChild(element);
}
```

**Changes during a share.** A sharer's switch to another window or tab raises `share-content-change` with `{ userId }`. A new resolution raises `share-content-dimension-change` with `{ width, height, type }`, which is the point at which a container can be resized if needed.

**Still images.** `screenshotShareView` captures the active share as a blob, and an object URL makes that blob displayable in an `img` element.

```javascript
const blob = await stream.screenshotShareView();
const url = URL.createObjectURL(blob);
const img = document.createElement('img');
img.src = url;
document.body.appendChild(img);
```